**Seeing what a coding session has used**

Priya, a freelance backend developer on a Max plan, has spent the morning refactoring with Claude Code and wonders how much of her allowance is left before she starts another big job. She doesn't need to leave the terminal to find out. Typing `/usage` at the start of a message shows the session cost, her plan usage limits and activity stats.

On a Pro, Max, Ultra, Team or Enterprise plan, the view also breaks down what counts against the plan limits. A colleague working behind a Claude apps gateway that tracks spend would see their spend through that gateway.

Two aliases run the same command: `/cost` and `/stats`. Priya uses `/stats` when she wants activity figures first, because it opens on the Stats tab.